Marisol works night shifts as a nurse and lifts three times a week before going in. She has been writing her weights on scraps of paper, and she can never remember whether she squatted more last month or this month. She wants one place on her phone to keep it all.

Hevy is a mobile app made for tracking gym workouts. In it, a user logs the exercises performed, the sets, the reps and the weights. The app also lets the user build workout routines, and it tracks progress over time. For Marisol, that means each session's numbers go into the app instead of onto paper, her regular sequence of lifts can be saved as a routine, and the question of whether she is getting stronger is answered by her logged progress.